To learn which key source to remove after a Console admin turns off API keys, read the text after the `·` in Claude Code's error, because it changes with the key's origin. Two hints name the environment variable: `Unset ANTHROPIC_API_KEY to use your claude.ai account instead` and `Unset ANTHROPIC_API_KEY and run /login to sign in with your claude.ai account`. One names a setting: `Unset the apiKeyHelper setting and run /login to sign in with your claude.ai account`. The others are `Run /login to sign in with your claude.ai account` and `Sign in again with your claude.ai account`. All five follow "Your organization has disabled API key authentication" (v2.1.169 or later).